"If it's a no, it's a no" is how the rule on red line outcomes is put for an AI use case that touches one of a team's red lines, the limits its practice profile CLAUDE.md treats as an automatic no. Partial contact counts, as does contact under a charitable reading, and Claude is instructed to announce it at once. Should something be different about the case, that discussion belongs to legal sign-off and not to triage. This is the red line check, Step 3 of the use-case-triage skill in the ai-governance-legal plugin of Anthropic's claude-for-legal repository.